An operations script at a publishing house already holds the organization's Admin API key, so Tomasz planned to reuse it to switch off a federation rule for a workspace that a departed contractor's pipeline had used. That credential is the wrong kind for this call.

Remove Federation Rule Workspace, the Claude API endpoint at `DELETE /v1/organizations/federation_rules/{federation_rule_id}/workspaces/{workspace_id}`, does not accept Admin API keys. It requires an OAuth access token whose scope is `org:admin`. Tomasz can get one by running `ant auth login --scope org:admin`, or through a workload identity federation rule, and then send it in the `Authorization: Bearer` header.

The token has its own reach: it manages rules whose `oauth_scope` is `workspace:developer` or `workspace:inference`. For rules with other scopes, a Console session may be needed.